Seeing a verification code after clicking a Claude login email means the link was opened on a device other than the one that asked for the email. To authenticate, the user types that code on the requesting device, for example the computer whose browser started the login. When the request and the click happen on one device, the "Sign in with Claude.ai" link redirects straight into the logged-in account.